**How invocation fields affect a skill's context loading**

`disable-model-invocation` and `user-invocable`, two frontmatter fields of a Claude Code skill, determine whether the skill's description is placed in Claude's context:

| Frontmatter | Description in context | Full skill content |
| :- | :- | :- |
| (default) | Yes | Loads when invoked |
| `disable-model-invocation: true` | No | Loads when invoked |
| `user-invocable: false` | Yes | Loads when invoked |

Only the description differs among the three cases in a regular session. The full content of `SKILL.md` loads at invocation in each of them.